**Queue agent operations in the Zoom Contact Center API**

`getQueueAgents` lists a queue's agents and `assignQueueAgents` assigns agents to it; both use the queue's `agents` path. `updateQueueAgent` updates one queue agent and `deleteQueueAgent` unassigns one, and these two add the agent's `{userId}` to the end of the path. All four belong to the Queues tag of the Zoom Contact Center API.

```
GET    /contact_center/queues/{queueId}/agents           getQueueAgents
POST   /contact_center/queues/{queueId}/agents           assignQueueAgents
PATCH  /contact_center/queues/{queueId}/agents/{userId}  updateQueueAgent
DELETE /contact_center/queues/{queueId}/agents/{userId}  deleteQueueAgent
```